Tomasz is running a six-week fundraising campaign for a community theater. Plans shift weekly, and he keeps scrolling through old Claude chats to find the donor letter draft and the latest budget notes.

Projects in Claude fit this kind of work. A Project is one workspace where he uploads documents and builds conversation history, so everything stays organized while context accumulates. The same reasoning covers a product launch with evolving plans or research that builds on previous findings.

There is a limit he should plan around: Projects are bounded. Whatever Tomasz uploads to the campaign Project exists only there, so a style guide placed in it will not reach his regular chats or other Projects. For a repeatable procedure he wants available everywhere, a Claude skill, which works in any conversation, is the better home.